A ceramics studio founder is making her first hire. She has never written a job ad, an interview guide or an offer letter, so she has nothing for Claude to work from and wonders how the drafts will be structured.

The job-post-builder skill in Anthropic's Small Business plugin has an instruction for this case. When Phase 2 finds no existing document, Claude builds from scratch, using that phase's reference file as the full template. That applies to the job post in Phase 3, the interview guide in Phase 4 and the offer letter in Phase 5.

She also won't get a merge question. That is the single question Claude asks when a user's existing document lacks components found in the reference file, offering to add them or keep the current format. With no earlier document, the skill says the question is not needed because "there is nothing to merge with."